To group archive searches by the script that made them, a newsroom developer compares timestamps. The grouping breaks whenever Claude runs two scripts close together.

The Claude API already provides a link. With programmatic tool calling, Claude's code in a code execution container (tool version `code_execution_20260120` or later) invokes her tools, and each code execution call has an ID starting with `srvtoolu_`. Every `tool_use` block that the code triggers names that ID in `caller.tool_id`:

```json
"caller": { "type": "code_execution_20260120", "tool_id": "srvtoolu_xyz789" }
```

The block that reports the finished run repeats it as `tool_use_id` (its `content` is omitted here):

```json
{ "type": "code_execution_tool_result", "tool_use_id": "srvtoolu_xyz789" }
```

She can key her log on that value to connect each search with the run's output. It differs from the `toolu_...` `id` on an individual `tool_use` block, which is the value her own `tool_result` must reference.